An engineering manager is reviewing a draft troubleshooting playbook before his team starts relying on it. He wants to know which parts it should contain and how to tell a well-supported pattern from a guess.

In Anthropic's oncall-kit, a triage reference has five parts: Symptoms, First checks, Correlation table, Known causes and Escalation. The correlation table pairs observations with a likely cause and a next step, and every row carries provenance, meaning a record of where the pattern came from. The kit's fictional runner-infra example writes provenance as a count plus incident IDs:

```
(seen 2×: INC-108, INC-122)
(seen 1×, unverified: INC-125)
```

The first belongs to a pattern seen twice. The second shows that a row can be marked unverified. The manager can check his draft for all five parts and for a note like these on every row.